# Design System Drift and the Design Plugin in Claude Cowork

A design system is a team's shared set of tokens, components, spacing rules and interaction patterns. Drift is any place where the product departs from that system. A design system drift review is a Claude Cowork use case, about 15 minutes long, in which Claude compares shipped screens and open pull requests (PRs) with the system and flags the departures.

## The Design plugin

Claude Cowork offers a Design plugin meant to speed up design work from exploration through to pixel-perfect specs. It covers six areas:

- critique
- design system management
- UX writing
- accessibility audits
- research synthesis
- dev handoff

Two of its commands serve different jobs.

**`/design-system`** audits, documents or extends a design system. It arrives already structured for a component audit that looks at naming, token use and hardcoded values, which makes it the command closest to drift work.

**`/ux-copy`** handles the words in an interface. It writes new UX copy or reviews existing copy, including microcopy, error messages, empty states and CTAs (calls to action).

## When the plugin is missing

A drift review does not depend on the plugin. In organizations where an admin manages plugins, the Design plugin may not be available yet. In that case the team skips the plugin step and gives Claude a plain-language review prompt, which asks it to list each departure from tokens, components, spacing or interaction patterns, rate its severity and suggest the system-compliant fix. That prompt works with no plugin installed.